**Q: Update call on a memory store returns 400. ID looks right. Why?**

Check whether the store is archived. The Claude API's beta Update a Memory Store endpoint (`POST /v1/memory_stores/{memory_store_id}`) fails with HTTP status 400 when the target memory store has been archived, even if the ID is correct. A memory store is a workspace-scoped, named container for agent memories.

While you are looking, confirm what goes in the path. The `memory_store_id` path parameter is a string holding the ID of the store you want to update, and that ID has the form `memstore_...`. It is the store's ID that belongs in the URL, not its display name.